**Q: I changed `tokenVersion` in my local values file an hour ago, and the MCP tunnel token looks the same. Did I miss a step?**

Probably the upgrade. For an MCP tunnel deployed with Anthropic's Helm chart through programmatic access, incrementing `tunnel.tokenVersion` requests a rotation, and the rotation takes place on the next upgrade of the release. Editing `values.yaml` by itself changes nothing in the cluster.

The value is a quoted string. If it was `"1"`, increment it like this:

```yaml
tunnel:
  tokenVersion: "2"
```

Then upgrade the release with the edited values, and the tunnel token is rotated. MCP tunnels on Claude Platform are in research preview.